# What retention does to a local session transcript over time

Transcripts that the Compliance API returns for local sessions (those running on users' machines) honor the organization's retention period. The messages endpoint, limited to Claude Enterprise organizations and in beta for some products, shows the effect in several ways.

**The beginning disappears first.** Once a session's earliest calls pass the retention period, the transcript opens with a single placeholder: a message whose `provenance.type` is `content_unavailable` and whose `provenance.reason` is `retention_elapsed`. The retained messages come after it.

**Surviving messages keep their identity.** A message `id` stays the same for as long as its turn is retained. Order should come from the response itself and not from `created_at`, because messages reconstructed from one inference call all carry that call's timestamp.

**Rewritten history can be withheld.** When a client rewrites its conversation mid-session, for example after context compaction, the transcript inserts a `synthetic_marker` message and continues with the new content the client sent. An extra rule applies if the organization has a finite retention period and the new content includes assistant messages. Everything up to and including the last of those assistant messages is withheld, a second marker notes this, and the reader sees only the user messages after that point, followed by the rest of the session.

**Eventually the session returns 404.** After every call has aged out, the endpoint answers 404 Not Found. That status alone does not show that retention was the cause, because three other situations produce it: the session belongs to an organization the key cannot read, the session does not exist, or zero data retention is in effect for it. A malformed session ID is distinguishable, since it returns 400 Bad Request.